**Getting a replacement after deleting a Claude API key**

Once a possibly compromised Claude API key has been revoked, you may need another key to take its place. There is no need to leave the page where you performed the deletion. The Claude Console's API keys page (platform.claude.com/settings/keys) also generates new keys, and the control that does so is the button labeled "Create key." The new key belongs in secure storage and should stay out of version control.